The `tabular-review` skill, part of the corporate-legal plugin in Anthropic's claude-for-legal repository, sets out safeguards for what it produces. Every output gets the work-product header, which is taken from the plugin config and placed as a top row. Every cell gets either a source citation or a flagged state. The summary given to the user after the table is written explicitly says that verification is required.